Lena writes most of her code with an AI assistant at her side. She has drafted a pull request for a repository of the Model Context Protocol (MCP) project, and much of the patch came out of sessions with that assistant. Her plan was to guess at the etiquette by skimming other people's pull requests.

She has no need to guess, because the MCP project has an AI Contribution Policy that sets out the rules for using AI when contributing to the project. It is one of the standing project policies, which apply to everyone who takes part in MCP, including in every repository under the `modelcontextprotocol` GitHub organization. Lena should read the AI Contribution Policy and check her patch against its rules before she opens the pull request.